A ticket reaches Hannah, the Microsoft Entra administrator at a publishing house: the gateway team wants editors to log in to the LLM gateway from Claude Desktop with their work accounts, and it needs "two IDs" from her.

Claude Desktop gateway single sign-on starts with an application registered in Entra ID. For browser sign-in, Hannah does the following:

1. In the Microsoft Entra admin center, she goes to **Identity > Applications > App registrations** and selects **New registration**.
2. She enters a name such as `Claude Desktop gateway`, chooses **Accounts in this organizational directory only**, and selects **Register**.
3. On the overview page, she copies the **Application (client) ID** and the **Directory (tenant) ID**, which are the two values the team asked for.

She doesn't create a client secret or add any API permissions, because neither is needed. The registration still needs its redirect URI, `http://127.0.0.1/callback`, on the **Mobile and desktop applications** platform.